**One turn in ten after a long wait**

If a tenth of a conversation's turns come after waits of 6 to 32 minutes, the shorter prompt cache duration gets expensive. In Anthropic's 20-issue triage test on Claude Sonnet 5.5 over the Messages API, that pattern made the 5-minute cache 54% costlier than the longer alternative (36% to 73% across three runs). At one delayed turn in twenty, the average gap was only 5%, which was within run-to-run variation. The cheaper choice at the 10% share was the 1-hour cache setting.